# Decision Guide: How Much Access Should a Zoom S2S App Request?

This guide applies advice from the OAuth scopes-architecture document in the partner-built Zoom plugin, part of Anthropic's knowledge-work-plugins GitHub repository, to an app using Zoom Server-to-Server (S2S) OAuth. Scopes are the permission strings that limit a token's API access. For S2S apps they are selected on the app's Scopes tab in Zoom Marketplace, and the token includes every configured scope.

**Does the app need account-wide admin access?** If it does not, leave that access out. The plugin's document says to request only the minimum, favoring a set like `meeting:read user:read` over `meeting:write:admin user:write:admin recording:write:admin` when the broader set is not needed.

**Is the operation specific?** If so, choose a granular scope, Zoom's newer and narrower scope type, instead of a broad classic one.

**Will the code show what it depends on?** Note the required scope in a comment on the function that needs it.

Those three questions match the three best practices the plugin's document lists: request the minimum scopes needed, use granular scopes for specific operations, and document required scopes in code.

**What did the token actually receive?** In S2S OAuth the answer is in the token response, which contains a space-separated `scope` string next to the access token:

```javascript
const { access_token, scope } = tokenResponse.data;
console.log('Scopes:', scope);
```

The plugin's sample value is "meeting:read user:read recording:write". Comparing the logged string with the app's needs shows whether any scope is missing or unneeded.